**How computer use chooses its tools**

Computer use in Claude Cowork and Claude Code follows an order of preference. Claude reaches for the most precise tool first, beginning with connectors, which link it to services like Slack or Google Calendar. Only when no connector exists does it take direct control of the browser, mouse, keyboard and screen. It then scrolls, clicks to open things and explores as needed, and Anthropic says it always asks for the user's explicit permission first.